**If we have no idea whether the customer has installed any of the bad parts, I assume the claude-for-manufacturing NCR just leaves that location out. Correct?**

No, the entry stays in and records that nobody knows. The NCR (nonconformance report) contract in the claude-for-manufacturing plugin of anthropics/claude-plugins-official illustrates this in its sample record, which uses made-up data. Containment lists where suspect parts physically are, and the sample's `installed_at_customer` entry pairs `qty: 0` with `checked: false`, meaning not verified:

```yaml
- { location: installed_at_customer, qty: 0, uom: each, checked: false, action: "Ask Example Aerospace whether any of the 120 have been installed.", urgency: immediate, owner: null, customer: "Example Aerospace", source_ref: "not verifiable from our records" }
```

An omitted location would read as "no parts there" when the truth is "not checked," so the contract has all five location types addressed.